# Design note: how Claude Code's marketplace allowlist and blocklist match

A marketplace source is the object that tells Claude Code where a `marketplace.json` comes from. Users create them with `claude plugin marketplace add`, which builds the object from a string, or by writing the `source` object in `extraKnownMarketplaces`. Administrators write objects of the same kind as policy: `strictKnownMarketplaces` is the allowlist and `blockedMarketplaces` is the blocklist.

The two lists do not match in the same way for every type.

| Type | Allowlist permits | Blocklist blocks |
| :- | :- | :- |
| `github` | Same `repo`, `ref`, and `path`; `repo` may be `owner/*` | The same, plus a `git` URL to that repository |
| `git` | Same URL, `ref`, and `path` | The same, plus other spellings of the same github.com repository |
| `url` | Same URL | Same URL |
| `file`, `directory` | Same path | Same path |
| `settings` | Same `name` and identical `plugins` | Same `name` |

For `url`, `file`, and `directory`, the lists are symmetric: one URL or path is compared in both.

For `github`, `git`, and `settings`, a block reaches further than an allow. Blocking a repository as `github` also catches a `git` source that points to it. Blocking it as `git` also catches different ways of writing the same github.com repository.

The `settings` type, whose fields are `name`, `plugins`, and `owner`, shows the gap most clearly. An allowlist entry requires both the name and an identical `plugins` value, so a marketplace with the approved name but a changed plugin list is not covered by that entry. A blocklist entry compares only `name`.